**Q: My manager wants to know who grades the answers when Anthropic says a Claude model "solved" a coding task at some price. Is another model judging the code?**

On Anthropic's internal agentic-coding benchmark, the grading comes from tests. The set has 370 repository tasks, and each one is graded by that repository's own tests. The API figures were measured with a plain API agent and a 128,000-token output cap. Dollar amounts are reported per attempt, meaning one try at one task, so they aren't a cost per solved task. When you see that Claude Opus 5.5 at `medium` effort solved 86.6% for $0.84 USD, read it as 86.6% of attempts passing at $0.84 per attempt under that setup.